Two data handling statuses cover Messages API requests sent to `/v1/messages` with the `computer` toolset or tool. The first is eligibility for HIPAA readiness. The second is eligibility for zero data retention, which comes with restrictions for Covered Models. Requests of this kind are how an application uses Claude's feature for desktop control by screenshot, mouse, and keyboard, known as the computer use tool.